Each step up from $2 input and $10 output per million tokens doubles the base price in the latest Claude lineup. The $2 / $10 rate is Claude Sonnet 5.6, the $4 / $20 rate is Claude Opus 5.6, and the $8 / $40 rate is Claude Fable 5.2. Below all three, rates starting from $0.10 input and from $0.50 output belong to Claude Haiku 5.5. To pay half of any of these prices, a developer submits the work through the Batch API.